**Q: Could someone show me Python that flattens a Claude tool definition into text I can embed? I'm not sure which fields to include.**

Use the name, the description and the parameter details. The `tool_to_text` function from the Claude Cookbook recipe "Tool search with embeddings" does this:

```python
from typing import Any

def tool_to_text(tool: dict[str, Any]) -> str:
    text_parts = [
        f"Tool: {tool['name']}",
        f"Description: {tool['description']}",
    ]
    if "input_schema" in tool and "properties" in tool["input_schema"]:
        params = tool["input_schema"]["properties"]
        param_descriptions = []
        for param_name, param_info in params.items():
            param_desc = param_info.get("description", "")
            param_type = param_info.get("type", "")
            param_descriptions.append(f"{param_name} ({param_type}): {param_desc}")
        if param_descriptions:
            text_parts.append("Parameters: " + ", ".join(param_descriptions))
    return "\n".join(text_parts)
```

The `Tool:` and `Description:` lines always appear. The `Parameters: ` line is added only when the `input_schema` has properties, with entries joined by commas. Newlines join the lines into one string.